**What kinds of image input does `ImageBlockParam` accept?**

*Our .NET service gets pictures from three places: uploads we hold as bytes, links to a CDN, and some files already stored through Anthropic's Files API. Do we need to convert them all to one format before calling Claude?*

No conversion to a single format is needed. In the Claude API C# SDK, every image travels as an `ImageBlockParam`, and its `Source` property takes one of three types that line up with your three cases:

- `Base64ImageSource` carries the image inline as base64 data, which suits the uploads you hold as bytes.
- `UrlImageSource` carries a URL, which suits the CDN links.
- `FileImageSource` carries a Files API id, which suits the files already stored there.

Pick the source type per image, then add each `ImageBlockParam` to the user message's `List<ContentBlockParam>`.